**Testing the S3 session adapter on a local MinIO server**

A developer can exercise the Claude Agent SDK's TypeScript reference adapter `S3SessionStore` against a real backend on their own machine. MinIO starts with `docker run -d -p 9000:9000 minio/minio server /data`, and the `minio/mc` image creates a bucket, for instance with `mc mb local/test`. The test run needs an endpoint, a bucket name, an access key and a secret key, each given as an environment variable. From `examples/session-stores/s3`, once `npm install` has finished, the `test:live` script takes them like this:

```bash
SESSION_STORE_S3_ENDPOINT=http://localhost:9000 \
SESSION_STORE_S3_BUCKET=test \
SESSION_STORE_S3_ACCESS_KEY=minioadmin \
SESSION_STORE_S3_SECRET_KEY=minioadmin \
  npm run test:live
```